Amara manages the catalog for an online furniture store and has 200,000 product descriptions to rewrite. Nobody needs them back immediately. While building her cost sheet, she also wants to know what it would add to have requests run only in the United States.

The Claude Platform has a price adjustment for each question. Batch processing, which handles large volumes of requests asynchronously, saves 50%. Her descriptions suit it because they can wait, so a job that would normally cost $400 would cost $200. Separately, for workloads that need to run in the US, Anthropic offers US-only inference at 1.1x pricing for input and output tokens. At that multiplier, a rate of $2 per million input tokens becomes $2.20, and $10 per million output tokens becomes $11. Amara enters one line as a discount and the other as a 10% premium.